`EnvironmentWorker`, the SDK helper for self-hosted Claude Managed Agents environments (beta) in Python, TypeScript and Go, can be driven through two methods. `run()` (Go: `Run()`) keeps going indefinitely and picks up sessions as they arrive. `handle_item()` (TypeScript: `handleItem()`; Go: `HandleItem()`) processes a single work item that a poller has already claimed, and it returns when the worker finishes with that item's session. The poller may be `ant beta:worker poll --on-work` or code of your own.